The `ncr-writeup` skill in Claude for Manufacturing searches earlier quality records when it writes a nonconformance report (NCR). If the quality document library is unavailable, it records `no_searchable_history` and never presents the nonconformance as a first occurrence. If the plant's or the customer's template is unavailable, it uses a neutral NCR structure covering its four questions and flags that the controlled template was not available. Those questions are what was found, against which requirement, how many parts, and where they physically are.